A release engineer runs an agent against her team's GitHub repository and wants every session to see exactly the code that passed review last Tuesday, not whatever has landed on the branch since. With the Anthropic Terraform provider (in public beta), she pins a commit in the `anthropic_beta_deployment` resource, which binds an agent to an environment, credentials, initial events and an optional schedule.

Under `resources.github_repository`, the `checkout` attribute picks a branch or a commit; left out, it defaults to the repository's default branch. The `commit` form has a single optional attribute, `sha`, a String holding the full commit SHA to check out:

```terraform
checkout = {
  commit = {
    sha = "<full commit SHA>"
  }
}
```

She pastes in the full SHA of the reviewed commit.